A cache read in Claude prompt caching is billed at 2.5%, 5% or 10% of the base input price, depending on the model. The 2.5% rate covers Claude Fable 5.2, Claude Mythos 5.2, Claude Fable 5.1 and Claude Mythos 5.1. The 5% rate covers Claude Opus 5.6, Claude Opus 5.5, Claude Sonnet 5.6 and Claude Sonnet 5.5. Outside those exceptions, as with Claude Opus 4.8, the rate is 10%.